Diego, a graduate student studying gestures in remote lectures, wants his Zoom bot to dump every picture to disk for analysis overnight. He is unsure how many bytes each part of an image takes.

Frames from the Zoom Meeting SDK come in I420 (YUV 4:2:0), which has three planes: Y, U and V. The meeting-bots guide in the partner-built Zoom plugin for Claude saves them in order. The Y plane takes width × height bytes, and the U and V planes each take (width/2) × (height/2) bytes. Inside `onRawDataFrameReceived`:

```cpp
int width = data->GetStreamWidth();
int height = data->GetStreamHeight();
yuvFile.write(data->GetYBuffer(), width * height);
yuvFile.write(data->GetUBuffer(), (width/2) * (height/2));
yuvFile.write(data->GetVBuffer(), (width/2) * (height/2));
```

If Diego later prefers real-time processing, the guide's second option is converting to OpenCV, which requires copying the planes into a contiguous buffer first.